**`/legal-response`: details for an NDA request**

Among the inquiry types that the `/legal-response` skill in Anthropic's Legal Productivity Plugin covers is `nda` or `nda-request`, for non-disclosure agreement (NDA) requests from business teams. The skill has Claude ask the user for five details: the requesting business team and contact, the counterparty name, the purpose of the NDA, whether it is mutual or unilateral, and any special requirements.

```
/legal-response nda
```